**Editing `tools[]` mid-conversation on the Claude API**

The `tools[]` array sits at the very front of the prompt prefix, and editing one of its entries during a conversation has two effects. The prompt cache restarts, and earlier thinking blocks become invalid. Sending those thinking blocks back returns a 400 on every account on Claude Opus 5.6, Claude Sonnet 5.6, Claude Fable 5.2 and Claude Mythos 5.2. Other models that run the same check may also return the error. To change a definition while leaving `tools[]` intact, use a `tool_addition` block with a `tool_definition` under the `inline-tools-2026-09-15` beta.